A digital strategy lead is planning a tour of research sites and has built a slide deck showing everything AI can do. He wonders whether that is the right way to open.

Anthropic's Enterprise AI Transformation Guide for Life Sciences points the other way: the most successful AI rollouts, it says, begin with listening rather than technology evangelism. It offers questions to ask. Where do scientists lose time to manual assembly work? Which workflows feel broken? What keeps regulatory teams compiling submissions late into the night?

The guide's reasoning is that starting with these pain points rather than the technology builds trust and makes sure the strategy addresses real needs. Scientists who see AI aimed at the problems that frustrate them daily become advocates rather than skeptics. The lead would open each visit with those questions.